**What a Claude Code plugin's MCP helper script finds in its environment**

Three variables reach the helper script that a plugin's MCP server config names: `CLAUDE_PLUGIN_ROOT`, `CLAUDE_CODE_MCP_SERVER_NAME`, and `CLAUDE_CODE_MCP_SERVER_URL`. Values the user saved through the plugin's `userConfig` prompts are not among them, and writing `${user_config.api_token}` into the field causes an error because a shell would re-parse it. An author whose script depends on such a value must make the script fetch it without Claude Code's help. The field in question is `headersHelper`.